A knitting-pattern resizer has stayed on an older Claude model, one from before Opus 4.6 and Sonnet 4.6. Its author wants Claude to work through the stitch arithmetic before replying and pencils in 500 tokens for that.

Older models use budget-based extended thinking, and 500 is too small. In the Messages API request, the `thinking` object takes `"type": "enabled"` along with `"budget_tokens": N`. Two limits apply to N: the minimum is 1024, and it must be less than `max_tokens`. The smallest valid budget looks like this:

```json
"max_tokens": 16000,
"thinking": {"type": "enabled", "budget_tokens": 1024}
```

This shape does not carry forward. `budget_tokens` is deprecated on Claude Opus 4.6 and Sonnet 4.6, and it returns a 400 on Opus 4.7+, Sonnet 5+ and Fable or Mythos 5/5.1/5.2, which use adaptive thinking.